**Decision guide: will tool search in the Claude Agent SDK work for your agent?**

Tool search lets an agent built with the Claude Agent SDK (TypeScript or Python) discover tools on demand instead of carrying every definition in its context window. Three questions show whether it fits a project.

**How large is the catalog?** The ceiling is 10,000 tools. At the small end, with fewer than about 10 tools whose definitions fit comfortably in context, loading everything upfront is typically faster, because every search adds a round-trip.

**How many tools arrive at once?** One search brings back at most five tools by default, the ones judged most relevant. The agent searches whenever the task needs a capability that is not already loaded.

**Which model and platform will run the agent?**

| Where the agent runs | Models that support tool search |
| :- | :- |
| General rule | Claude Opus 4, Sonnet 4, Haiku 4.5, and later |
| Google Cloud's Agent Platform | Claude Opus 4.5, Sonnet 4.5, Haiku 4.5, and later |

The Agent Platform sets a higher bar: Opus 4 and Sonnet 4 qualify under the general rule but not there. On any earlier model, the SDK loads tool definitions upfront, and no value of the `ENABLE_TOOL_SEARCH` environment variable overrides that. Before Claude Code v2.1.221, the SDK disabled tool search for all Agent Platform models unless `ENABLE_TOOL_SEARCH` was set.

Microsoft Foundry deployments hosted on Azure reject tool search server-side, so the SDK loads definitions upfront for them as well. Where the model and platform both qualify, tool search is on by default, although setting `CLAUDE_CODE_DISABLE_EXPERIMENTAL_BETAS` keeps it off.